**Paycor WISE Assistant (Claude marketplace plugin)**

Paycor WISE Assistant is a plugin listed in the Claude marketplace. It connects Claude to Paycor's workforce intelligence experience, bringing the WISE Assistant into Claude. WISE Assistant itself is Paycor's AI-powered assistant, and the listing names three things that it helps users do: complete Paycor workflow tasks, find workforce insights, and answer questions about HR and payroll.